# Questions and answers: fixed headers on Claude custom connectors

A custom connector adds a remote MCP (Model Context Protocol) server to Claude by its URL. A request header is a fixed value that Claude sends to that server with every request.

**My Add custom connector dialog has a Sign-in method menu. How do I send a key?**
Select **API key**, type the key, and use **Send as** to choose the header that carries it.

**Where does a header that isn't the key go in that dialog?**
Click **Add extra header**, which is under **Other options**.

**Can a header do something besides authenticate?**
Yes. GitHub's remote MCP server is an example. Enter the base URL `https://api.githubcopilot.com/mcp/`, choose **Custom header**, and set the name to `X-MCP-Readonly` and the value to `true`. GitHub's server then offers only its read-only tools to everyone who uses the connector, and you don't have to register a GitHub App.

**The GitHub connector is already added. How do I stop Claude from using write tools?**
On the connector's page, open **Tool permissions** and mark the write tools as **Blocked**. Each person does this for themselves.

**Does each member of my organization get a separate key?**
No. A credential in a header is shared by the entire organization on a Team or Enterprise plan, which suits an internal tool or a service account. Use OAuth when people need to sign in with their own accounts.

**Which plans support request headers?**
Free, Pro, Max, Ultra, Team and Enterprise all do.